"GS/MS/JPM standard" is the phrase that defines investment banking quality in an eight-item list checked before a company strip profile slide is delivered. The other seven items are real data in all four quadrants, no leftover placeholder text, company brand colors, accent bars on all section headers, a properly formatted financial table, sources cited at the bottom, and no text overflow or cutoff. The list is the quality checklist of `/one-pager`, a command in the Investment Banking plugin of Anthropic's anthropics/financial-services repository.